A 400 error reading `messages.N.output_config: Extra inputs are not permitted` stops a podcast show-notes generator the first time it tries to lower Claude's effort midway through a chat. The model is Claude Opus 5.6 on the Claude API, which is supported, and the `system` message looks right.

What is missing is the opt-in. Per-message effort, a beta feature that changes the effort level through a `system` message, requires the beta value `mid-conversation-output-config-2026-07-01`. In the Python SDK, call `client.beta.messages.create` and pass:

```python
betas=["mid-conversation-output-config-2026-07-01"],
```

The `N` in the error is the index of the `system` message in `messages`. If the generator later runs on Amazon Bedrock (`bedrock-runtime`), the same string travels differently: it belongs in the `anthropic_beta` array of the request body, not in a header.